**I run cURL tests and Anthropic CLI commands from the same terminal while building Linked billing. Anything to watch for?**

**Answer:** Yes, the environment variables conflict. In Linked billing (beta on the Claude API), cURL requests use your service account's access token in `ANTHROPIC_AUTH_TOKEN`, while the CLI and SDKs authenticate as your operator service account through federation settings. `ANTHROPIC_AUTH_TOKEN` takes priority over federation, and so does `ANTHROPIC_API_KEY`, so either one left in the environment wins over those settings.

Set `ANTHROPIC_AUTH_TOKEN` only where cURL runs. Wherever SDK or CLI code runs, clear both variables:

```bash
unset ANTHROPIC_AUTH_TOKEN
unset ANTHROPIC_API_KEY
```

Two terminal sessions, one for cURL and one for the SDK and CLI, keep the settings apart.